Claude Academy's roster prompt, from the course "Building Effective Human-Agent Teams," asks an AI to propose a roster for a team of people plus one shared AI agent. The person using it supplies the team members, what each is good at, the project and its deadline. The prompt opens this way:

```text
Here's my team and a project we're starting: [team members and what each is good at; the project and its deadline]. Propose a roster for a human-agent team that includes one shared AI agent like you.
```